**Group spend limits on Claude Enterprise plans**

A group spend limit is a per-user monthly spend limit assigned to a group in a Claude Enterprise organization. It applies to every member of that group, which saves admins from setting a limit for each member individually. Group limits work alongside individual spend limits: if a member has an individual limit, it takes precedence over any group limit. Owners, Primary Owners, and custom roles with the Billing permission set to "Can manage" manage group spend limits in Organization settings > Usage.